**Q: Shell process behind our Claude agent died mid-task. Should I skip the tool result and start over, or is there a proper way to tell Claude?**

Tell Claude in the tool result. The bash tool (`bash_20250124`) on the Claude API is a client tool: Claude names a command in a `tool_use` block, your application runs it, and you answer with a `tool_result` block. A broken session gets reported the same way as a failed command. Put the error message in the block's `content` and add `is_error` set to `true`, which marks that tool call as failed. In Python:

```python
tool_results.append(
    {
        "type": "tool_result",
        "tool_use_id": content.id,
        "content": result,
        "is_error": True,
    }
)
```

Here `tool_results` is the list you send in the next `user` message, `content` is Claude's `tool_use` block, and `result` is the text describing what went wrong.